**Q: Ran plain `cargo add anthropic` for my Rust project. Anything else before I can use Claude on Microsoft Foundry?**

Yes. The documented Rust setup for Claude in Microsoft Foundry turns on the `foundry` feature of the `anthropic` crate and adds `tokio` with its `macros` and `rt-multi-thread` features:

```bash
cargo add anthropic --features foundry
cargo add tokio --features macros,rt-multi-thread
```

Your plain command omitted the `--features foundry` flag, so run the first line as shown. If you plan to authenticate with Microsoft Entra ID, add three more crates, which bring in the Azure Identity library and `anyhow`:

```bash
cargo add anyhow azure_core azure_identity
```